Marisa, a nurse on rotating shifts, has one free evening to choose a vacation spot. Her usual method is two dozen browser tabs, a notes file and a blank spreadsheet that she fills in by hand, and it tends to eat the whole weekend.

The Claude app fits this job because it can research several travel destinations and build a comparison spreadsheet in a single conversation. Searching sites, taking notes and organizing data would typically take hours across multiple tools. Marisa toggles Web Search on in the chat bar before starting. If she has the new Claude experience, there is no such toggle, and Claude searches the web when it helps. She then describes the places she is weighing, asks Claude to research them, and requests a spreadsheet that shows them side by side. She gets structured results back in the same conversation.